**Role has Claude Code attached. Group still can't use it. Claude Enterprise. Why?**

Check the organization-wide toggle first. In Claude Enterprise, a group can use a surface (a place where members use Claude, such as Claude Code or Claude chat) only when two layers both allow it. The first is the on/off switch that each surface has for the whole organization. The second is the role grant. The organization switch is the ceiling: when it is off, nobody has that surface, regardless of what their role allows. A role grant decides who has access only under that ceiling, so attaching Claude Code to a role has no effect while Claude Code is off for the organization.